The proxy's certificate gets checked on the way in, a print shop's developer reasons, so even a hijacked delivery network in front of Anthropic couldn't pose as the shop and receive Claude's print-queue calls.

An MCP tunnel in Claude Enterprise gives no such guarantee. Its TLS session, from Anthropic to the shop's proxy, defeats a content delivery network (CDN) that only forwards or logs that hop. A compromised CDN can do more: it can steal the connect token and the setup token in transit, or steal an Owner's claude.ai session, and an Owner can create both tokens. The TLS session doesn't stop that CDN from adding its own certificate authority (CA) and receiving the shop's requests.

Anthropic sends no email about a CA change, so the developer should check the tunnel's CAs after setup and on a schedule.